# Code review: four fixes in a Claude API Java SDK service

A pull request adds several Claude API features to a Java service. The reviewer left four comments.

**1. Reading tool input.** The patch contains this line, where `toolUse` is a non-beta `ToolUseBlock`:

```java
toolUse.input()
```

That method is missing from `ToolUseBlock`, and from `ServerToolUseBlock` as well. Convert the raw value:

```java
toolUse._input().convert(MyInput.class)
```

`MyInput` must be a record or carry `@JsonProperty` on its fields. `._input().convert(Map.class)` is the option when no class is wanted. The beta `BetaToolUseBlock` differs: it offers `.input(MyInput.class)`.

**2. An ambiguous null.** For cache diagnostics, which is non-beta, the first turn was written as `.previousMessageId(null)`. The call is ambiguous until the null is cast:

```java
.diagnostics(DiagnosticsParam.builder().previousMessageId((String) null).build())
```

Subsequent turns supply `.previousMessageId(previous.id())`, with `previous` being the earlier response. The block being cached needs a `CacheControlEphemeral` mark.

**3. A shortcut that does not exist.** In the context editing setup (beta), the author called `.inputTokensTrigger(N)` on the builder of the edit, the object that describes what to clear. The edit builder has no such method. Construct a `BetaInputTokensTrigger` on its own, then hand it to the edit's builder. Running `javap` on the edit and trigger classes shows the exact setter names.

**4. Half an MCP connector.** The patch calls `.addMcpServer(...)` and stops. The connector, a beta feature sent through `client.beta().messages()` that attaches an MCP (Model Context Protocol) server, also takes a toolset:

```java
.addTool(BetaMcpToolset.builder().mcpServerName(...).build())
```